**Claude Code keeps asking permission to take over my whole screen partway through computer use tasks. How do I skip that prompt?**

Change one setting. In your Claude Code session, run:

```text
/config
```

Then set **How Claude uses the apps you allow** to **Full control**. After that, Claude takes full control of the screen without asking.

The prompt comes from background mode, which computer use in the Claude Code CLI offers on macOS 15 or later with Claude Code v2.1.340 or later. While working in the background, Claude sometimes needs your entire screen, and it requests full control at that point unless an approval you gave earlier still applies. Keep in mind that under full control, your other visible apps are hidden until Claude finishes the turn.